Interleaved thinking is the thinking Claude does between tool calls. A prompt can steer it, just as a prompt can steer the thinking that happens before Claude responds. One use is asking Claude to reflect on tool results:

```text
After receiving tool results, carefully reflect on their quality and determine optimal
next steps before proceeding. Use your thinking to plan and iterate based on this new
information, and then take the best next action.
```